**`Couldn't read the stored credentials for MCP server` in Claude Code**

```text
Couldn't read the stored credentials for MCP server "<name>", so the request didn't run. If your Mac's keychain is locked, unlock it, then try again.
Couldn't read the stored credentials for MCP server "<name>", so the request didn't run. Try again.
```

Either form means Claude Code couldn't read the credential store in which it keeps your sign-ins for OAuth MCP servers, so a request to the server didn't run. The stored sign-ins are unchanged. Try again once the store can be read, and sign in again only if the server then asks you to.